An owner of two flower shops would like a page she can scan visually, but she does not want to lose the spreadsheet she sorts each week.

She keeps both under the report-pack skill in Anthropic's Small Business plugin. The skill has Claude render the briefing as one HTML artifact in the house artifact style defined in `../../shared/artifact-style.md`. The artifact is added to the chat summary and workbook and never replaces them.

Its layout is specified as follows:

- Headline metrics are stat tiles, with their comparisons as context lines.
- Grouped report rows form a table with tabular-nums.
- The business snapshot from the `business-pulse` skill sits in its own panel below, and its watch-list items carry status pills marked warn or critical.
- Data sources that are down are named in one quiet footer line.